"How does it know what to look at?" asks Priya, a data engineer whose repository holds hundreds of pipeline files, of which she edited four. She wonders whether she has to list them by hand.

The `/pr-review-toolkit:review-pr` command in the PR Review Toolkit plugin tells Claude to work out the review scope from git. Claude is instructed to check git status and to list the modified files:

```
git diff --name-only
```

It is also told to check whether a pull request already exists:

```
gh pr view
```

The command then has Claude identify the file types among the changes and decide which reviews apply to them. The plugin's review agents analyze the git diff by default, so their attention goes to Priya's changes.